**Q: Terms accepted for Enterprise Frontier Safeguards. Who hooks up the bucket and key for requests that go through the vendor's product, us or them?**

The vendor makes the connection. When you use Enterprise Frontier Safeguards (EFS, in beta) through a vendor, your company holds its own bucket and key, and the vendor helps you set them up. Ask the vendor how to do that. The vendor then connects the bucket and key and turns on EFS in its product, so accepting the terms in Anthropic's Verification Portal isn't the final step. Leave the Claude Console out of it: don't add cloud resources there for requests sent through the vendor. EFS applies to these requests only if the vendor supports it.